`Anthropic`, the C# package of the Claude API SDK, is licensed under the Apache License, Version 2.0 from version 13.0.0, its first release to use API version `2026-10-21`. Versions before that remain under the MIT License. The other C# packages follow their own numbering: `Anthropic.Bedrock`, `Anthropic.Vertex`, `Anthropic.Foundry`, `Anthropic.Aws`, `Anthropic.GoogleCloud`, and `Anthropic.Mcp` each change license in their 1.0.0 release. The change asks nothing of your code.